**Lecture notes: which boundary does each EFS rule follow?**

Enterprise Frontier Safeguards (EFS) is in beta on Claude Platform on AWS. Some of its rules attach to a workspace and others to an organization.

**Workspace-level rules**

1. Coverage is total within a workspace. After EFS is on, it applies to every request to every model there.
2. Partial adoption therefore means multiple workspaces: traffic that should use EFS goes to one, and the rest goes to another.
3. The Default Workspace is excluded and can't use EFS.
4. A workspace depends on customer-owned storage. Switching to another bucket is possible, while giving up the bucket removes the workspace from EFS.

**Organization-level rules**

1. Access is obtained for the organization. It turns on the Compliance API for the organization and leaves EFS off in every workspace.
2. Access can't be removed by the customer alone. The request goes to the Anthropic account team.
3. A bucket should be planned for use with a single Anthropic organization.
4. Protected health information (PHI) is separated by organization. EFS is not a HIPAA-eligible service and falls outside the customer's Business Associate Agreement (BAA), so PHI must never be sent to a workspace that uses EFS. Workloads with PHI belong in a separate organization that has HIPAA readiness turned on. HIPAA readiness needs a BAA with Anthropic, and a BAA rules out EFS on two other platforms.

**Point to remember.** A second workspace answers the question "how do I keep some traffic off EFS?", and a second organization answers "where does PHI go?"